**Q: How is MCP layered? How many layers, and which wraps which?**

The Model Context Protocol (MCP) consists of two layers. Conceptually, the data layer is the inner layer and the transport layer is the outer layer.

The inner data layer defines the JSON-RPC based protocol for client-server communication. It covers capability and version discovery as well as core primitives such as tools, resources, prompts and notifications.

The outer transport layer defines the communication mechanisms and channels that enable data exchange between clients and servers. Its concerns include transport-specific connection establishment, message framing and authorization. Put briefly, the data layer says what messages mean, and the transport layer carries them.